A code-search product loads entire repositories into one prompt on Claude Sonnet 4.5. Small projects still work, yet a large monorepo returns an error even though the request carries the `context-1m-2025-08-07` beta header that used to make it fit.

The cause is a retirement. On April 30, 2026, Anthropic ended the 1M token context window beta for Claude Sonnet 4.5 and Claude Sonnet 4. From then on the header had no effect on those two models, and any request over the standard 200k-token context window returned an error.

Resending the header will not help. The migration path for a 1M context window was Claude Sonnet 4.6 or Claude Opus 4.6, both of which include it at standard pricing with no beta header. The developer switches the model and drops `context-1m-2025-08-07` from the request.